**Where do I start if I want my EKS pods to call the Claude API with federated identity?**

Start in the Claude Console. Workload Identity Federation (WIF) lets a workload exchange a signed identity token for a Claude API access token, and its setup lives on the Workload identity page at `platform.claude.com/keys/workload-identity`. Click **Connect workload** and pick the **AWS** tile.

The wizard then takes you through three resources and creates them for you: the federation issuer (your cluster's OIDC issuer), an Anthropic service account, and the federation rule that maps matching tokens to that service account. If you would rather script the setup than click through it, send the same values to the Admin API.